**Step 6 of the math-olympiad skill: revise**

Revision is step 6 of the math-olympiad skill in anthropics/claude-plugins-official, and it runs when verification finds a hole in a proof. A reviser agent receives only the cleaned solution and the verifier's hole report, still without access to the solver's original thinking. Up to 3 revise cycles are allowed, after which the verifier vote is re-run on the revised proof. If the hole is fundamental, the reviser says so and returns "Verdict: no confident solution" with whatever partial progress remains.